Suppose two Model Context Protocol (MCP) contributors disagree on a technical point in a pull request. They take it to the Maintainer whose scope covers it, and next to a Core Maintainer. Had the argument occurred in a Working Group, the WG Lead would hear it first; in an Interest Group, the IG Facilitator would. A Core Maintainer remains the second stop, and 5 business days is the timeline in each setting. These routes are the technical-disagreement rows of the escalation matrix in SEP-2148, the MCP Contributor Ladder created on 2026-01-15.